**Worked example: a stalled MCP tunnel rollout on Helm (Claude Enterprise)**

An operator applies a change to an MCP tunnel install named `mcp-tunnel`, and the rollout doesn't finish. The old pods are still serving, but they serve only until they restart, so she starts the repair at once. The status of a new pod decides her next step.

The new pod shows `Init:CrashLoopBackOff`. That status and `Init:Error` share one diagnostic, the log of the `check` container:

```bash
kubectl -n mcp-tunnel logs <pod> -c check
```

Had the log reported a certificate error, she would have gone through the causes of `tls handshake failed`. It names a bad value instead, so she corrects that value and applies the change.

The next pod reports `CreateContainerConfigError`. For this status she checks that `tunnel.connectTokenSecret` names a Secret containing a `connect-token` key. It points at the wrong Secret, and she fixes the reference.

On the following attempt the status is plain `CrashLoopBackOff`, with no `Init:` prefix. Here she reads two logs, one for each container:

```bash
kubectl -n mcp-tunnel logs <pod> -c tunnel-client --previous
kubectl -n mcp-tunnel logs <pod> -c mcp-proxy --previous
```

The proxy's error names a value, which she corrects before applying the change again.

Finally a new pod sits in `Pending`. A rollout adds a pod, so she checks whether the cluster has room for it. It doesn't, and she frees some space. If the pod had then reached `Running` without becoming Ready, she would have investigated both the tunnel client's connection and the tunnel's capacity.

For a research preview tunnel in claude.ai, these steps are valid only on release 3.0.0 or later.